**Q: How do I see only one person's spend limit increase requests in the Claude API? Can I search by email?**

The requester filter works on user IDs, not email addresses. On the beta endpoint `GET /v1/organizations/spend_limit_increase_requests`, pass the optional query parameter `actor_ids[]`. It is an array of strings, and each string is a `user_...` tagged ID such as `user_01WxYzAbCdEfGhJkMnPqRsTu`.

```bash
curl -G https://api.anthropic.com/v1/organizations/spend_limit_increase_requests \
    --data-urlencode 'actor_ids[]=user_01WxYzAbCdEfGhJkMnPqRsTu' \
    -H 'anthropic-version: 2026-10-21' \
    -H "Authorization: Bearer $ANTHROPIC_API_KEY"
```

Since the parameter is an array, it can hold the IDs of several requesters. One exception applies: requests from someone who is no longer a member of the organization are excluded from this endpoint's results.